Chunk, CircleCI's autonomous agent built with Claude, accepts tasks in three ways. A task can trigger automatically, as with periodic runs to fix flaky tests. A user can initiate a task, for example to fix a failed build. A task can also come as an ad-hoc prompt entered through Chunk's chat interface.